Someone building a workflow for Claude might be tempted to paste an API key into the instructions so that Claude can get into a system, then share the result with colleagues. Anthropic's guidance rules this out: credentials do not belong in a skill under any circumstances. Reviewers should look for them when vetting skills, and champions, the power users who build skills for their departments, should learn the rule during training. The right way to give a skill authenticated access is a Claude connector.